**Catching an address that points to the wrong collection**

Oren's agency hosts several plugin repositories with similar names, and a colleague once pasted the sales team's address into the designers' configuration. He would like the app to refuse a collection that isn't the intended one.

Claude Desktop on 3P (third-party deployment) offers the `expectedName` string for this. It is a field of an entry in the managed-configuration key `allowedPluginMarketplaces`, available since version 1.17377.1, which lists the marketplaces shown on the Plugins page. A marketplace has a name in its manifest, and when that manifest name differs from `expectedName`, the app rejects the marketplace.

```json
{
  "source": "github",
  "repo": "example-agency/design-plugins",
  "expectedName": "design-tools"
}
```

With this entry, a repository whose manifest carries any name other than `design-tools` is rejected.